**Handling `pause_turn` with web search**

`pause_turn` is a `stop_reason` value that the Messages API can return when it pauses a long-running turn, such as one in which Claude is using the web search tool. To resume, the developer takes the `content` of that response and sends it back as an assistant message. The follow-up request includes the same tools as the original one. Claude then continues from where the turn was paused.